Priya runs internal tooling at a logistics company. Her manager wants to know how many documents and small apps colleagues built with Claude on the first of September, and she had planned to ask around by email.

The Claude API has an endpoint for this, Get Artifact Activity. It reports artifact creation across the organization for one day, broken out by MIME type. Priya sends an HTTP GET to `https://api.anthropic.com/v1/organizations/analytics/artifacts` and names the day in the `date` query parameter, written as YYYY-MM-DD:

```
GET https://api.anthropic.com/v1/organizations/analytics/artifacts?date=2026-09-01
```

The day is a UTC day. Dates before 2026-01-01 aren't accepted. Data typically arrives with a 1-day lag and may shift by a few percent over the following days. If the date is too recent, the error names the latest available day. Her API key needs the `read:analytics` scope.